Prompt caching changes how a turn is counted under Resumable Messages, a beta feature of the Claude API. Complete blocks up to a cache breakpoint count as cache writes or cache reads. Cache lifetime can add cost: a 5-minute cache can expire while a long response is being generated, and the request that resumes the turn then writes the prompt to the cache again.